An eligibility mark on a user profile leaves the Enterprise Frontier Safeguards (EFS) decision with Anthropic. The decision usually arrives within seconds, and Anthropic can still decline a customer that the platform marked. In that case, or when EFS is withdrawn, `programs.efs.status` (`Programs.Efs.Status` in C# and Go) reads `rejected`. The platform then treats the customer as a customer without EFS. Setting the mark a second time leaves the `rejected` status as it is.